Midway through a long essay-similarity check, a teacher asks a grading assistant, "How many essays are in this set?" The app queues the question until the pause expires, and the teacher sees silence.

With async tools on the Claude Messages API, the app should stop holding the `wait` call from `claude-opus-5-6` as soon as a user message arrives. It answers the call with a `tool_result` and puts the teacher's own text last in the same `user` message, after any late results (follow-up results for earlier calls).

If a call stays running, as the check does here, Anthropic recommends adding a space and then this text to the end of the answer's `content`:

```text
If a message from the user follows that you have not answered and it needs a tool call, make that call now. Otherwise write your reply in a response with no call, even if you can only say that the work is still running. Do not call wait in that response.
```